Daniel, a paralegal helping with due diligence on a business sale in Australia, needs records about a person and not a company. He is checking whether the search plugin his team uses in Claude has anything for individuals.

It does. The InfoTrack plugin in the Claude marketplace lists three tools for individuals under the `asic_mcp__` prefix:

```
asic_mcp__order_individual_lookup
asic_mcp__order_individual_extract
asic_mcp__fetch_individual_extract_order
```

Two of them are named as orders, one for an individual lookup and one for an individual extract. The third is named for fetching an individual extract order. Daniel can tell them apart from InfoTrack's other `asic_mcp__` tools by the word `individual`, since the five tools for companies and other bodies carry `organisation` in their names.